**I figured the corporate launcher runs once at the top and everything below inherits it, so mine grabs an exclusive lock. Is that safe with Claude Code?**

Not as written, because the launcher doesn't run just once. With `CLAUDE_CODE_PROCESS_WRAPPER` set (Claude Code v2.1.208 or later, ignored on Windows), Claude Code applies the launcher to every nested self-spawn, meaning each process it starts from its own binary, even when the parent already came through the launcher. Your script therefore has to tolerate being invoked from inside itself.

If it acquires an exclusive resource such as your lock, it must detect that it already holds that resource before continuing to its final `exec "$@"`.